**Q: "Dignity-driven AI." Who came up with it, and what does it mean?**

A: The National Domestic Workers Alliance (NDWA) coined the phrase for its approach to AI, including Ask Aya, its Claude-based support tool for domestic workers. Chief Strategy and Impact Officer Alistair Stephenson told Anthropic that dignity-driven AI begins from a different question. The starting point is not "What can this technology automate?" but "Whose life and work can this improve, and who gets to decide?" He defined the term as using technology to strengthen workers, support human connection, expand worker voice, and improve the quality of work.